`truncated` signals that a list of connections might be incomplete. It accompanies `oauth_connections.data`, which `GET /v1/user_profiles/{id}` returns in Claude Platform OAuth linked billing (beta) to list a user profile's connections to your app. A connection is the record tying a customer's Claude organization to the profile. The list holds at most 100 of them, and it is available for any status, whether `connected`, `disconnected` or `not_connected`.